Remove User (`DELETE /v1/organizations/users/{user_id}`), the beta Claude API endpoint that removes a member from an organization, responds to a successful call with HTTP status 200 and a JSON object of three fields: `type`, `user_id` and `id`. The `id` field is deprecated in favor of `user_id` and carries the same value.

```json
{
  "id": "user_01WxYzAbCdEfGhJkMnPqRsTu",
  "type": "user_deleted",
  "user_id": "user_01WxYzAbCdEfGhJkMnPqRsTu"
}
```